An online tutor plans to rely on Claude Pro to prepare materials minutes before each lesson. He has built his schedule around the five-hour limit and the weekly limit, and he assumes that nothing else could ever slow him down.

Those two limits may not be the only ones. On the Claude Pro plan, additional usage limits may apply so that Anthropic can manage capacity and ensure fair access for all users. At its discretion, Anthropic may limit usage in other ways, for example with weekly and monthly caps or with limits on model and feature usage. It also does not guarantee uninterrupted service. Pro includes priority access during high-traffic periods, but that is not a promise of constant availability, so the tutor should leave some slack before each lesson.